Ngozi runs a small translation agency and has hired a contractor to build an internal tool that drafts first-pass translations. Before signing off on the project, she wants to know whether the tool can be used from the country where her team works. A colleague forwarded her a list of countries copied into a forum post two years ago, and she was about to base her decision on it.

The tool would rely on the Claude API, the interface through which a developer's software uses Claude. Anthropic supports using the Claude API in a number of locations. The place to check for updates on where the Claude API is supported is Anthropic's website. Ngozi should set the forum post aside, look up her country there, and check the website again later if her agency opens an office somewhere new.